Before Claude can work from a personal journal kept on a Mac, Windows or Linux computer, the journal needs an address that Claude can reach. For the solstone connector, a paid service called solstone.me supplies that address, and it is needed alongside the solstone journal itself. Anyone reaching the journal by a different route can consult the setup guide at support.solstone.app, where both methods are covered.